A customer support widget with a C# backend shows a typing indicator while Claude's answer streams in. The developer wants to hide the indicator when the answer is over. She guesses at a method name, writes `streamEvent.TryPickMessageStop`, and finds that the method cannot be resolved.

That method does not exist in the Claude API C# SDK. `RawMessageStreamEvent`, the type of each event read from `client.Messages.CreateStreaming(parameters)`, has TryPick methods that test which kind of event it holds, and their names drop the `Message` and `Raw` prefixes. The one for the end of the message is `TryPickStop`.

The fix is to replace `TryPickMessageStop` with `TryPickStop` and hide the indicator when that check succeeds. The similarly named `TryPickContentBlockStop` is a separate method, for the end of a content block.